**Restricting a tool argument to Celsius or Fahrenheit**

A weather tool that understands just two temperature units can state that limit in JSON Schema. For the Claude API, declare `unit` as a string property with an `enum` of the permitted values and a `description`:

```json
{
  "unit": {
    "type": "string",
    "enum": ["celsius", "fahrenheit"],
    "description": "The unit of temperature, either 'celsius' or 'fahrenheit'"
  }
}
```

In the `get_weather` tool, this property sits under `properties` next to a described string `location`, within a schema of `"type": "object"` that has `"required": ["location"]`. The whole object is the tool definition's `input_schema`, which defines its expected parameters.